**Archiving one thread of a Managed Agents session**

When a developer wants to archive a single execution thread inside a Managed Agents session (a beta feature of the Claude API), two identifiers are needed: the ID of the session and the ID of the thread. They are placed in the URL rather than in JSON, and the example calls go out as a `POST` with nothing in the body.

```
POST /v1/sessions/{session_id}/threads/{thread_id}/archive
```

This operation is named Archive Session Thread.